The failure handling setting in Inference hooks for Claude Enterprise decides what happens when the organization's AI security server gives no usable verdict. It applies in three cases: the server is unreachable, it returns an error, or it doesn't respond within the timeout. The organization picks one of two outcomes. Either the request is blocked, or it is allowed to proceed without inspection.